Hitting the monthly spend cap on Claude Models on Google Cloud (Anthropic managed) doesn't force an organization to sit out the rest of the month. It can ask Anthropic for higher limits, which is also how to get the cap lifted. Some organizations must make that request through sales or their Anthropic account representative: those with customer-managed encryption keys (CMEK) turned on, HIPAA readiness, or zero data retention (ZDR). Others can use the Claude Console form and mention the cap under **What are you building, and why do you need higher limits?**.